For a hotel chain's guest chat, an engineer has separated room descriptions from instructions with rows of dashes and capital-letter headings. He wants a consistent way to mark where reference material begins and ends in the prompt he sends to Claude.

Anthropic's customer support guide for Claude marks such material with XML tags. Every block of static content, meaning fixed company or product information, sits between `<static_context>` and `</static_context>` inside its Python prompt string. The Acme Insurance example does this for general company details, car insurance and electric car insurance. Here is its car insurance block, shortened:

```python
STATIC_CAR_INSURANCE = """
<static_context>
Car Insurance Coverage:
...
Optional coverages include:
- Rental car reimbursement
- Roadside assistance
- New car replacement
</static_context>
"""
```

The hotel engineer can drop the dashes and give rooms, dining and check-in details one string each. Each string opens and closes its own pair of tags, using the same tag name every time.